**Porting an app from the Messages API to Managed Agents: where does the credit token go?**

*Our old code retried refused requests on a second Claude model and passed along a token to avoid paying for the cache again. I can't find the equivalent field for our agent.*

There isn't one. Fallback credit, the discount on retrying a refused request on another model, isn't available in Managed Agents. It exists only on the Messages API, and it's in beta there, behind the `fallback-credit-2026-07-01` header and on select models. Any workload that stays on the Messages API can keep redeeming `fallback_credit_token` as before. For the agent, handle the refused turn the way Anthropic's "Refusals and fallback" guidance describes for Managed Agents.